**Tired of supervising every step**

Kwame maintains an old internal application and needs to move it to a new structure. The work runs through many stages, and different parts of the application come with different requirements. So far he has split the job into tiny requests, pasting each result into the next prompt and watching over every step. It takes up his whole day.

For long work of this kind, the model family to use is Claude Opus. Opus excels at working independently on complex projects for extended periods. It can manage multi-step processes and navigate different requirements without much human intervention, so Kwame can hand it the larger project instead of a string of fragments.

He should budget for the trade-off. Claude Opus has moderate latency and a higher cost, so he pays more and waits longer in exchange for Claude's highest level of intelligence.